**Three mistaken beliefs about deprecation on the Claude API**

**Belief 1: Only models get deprecated.** Request parameters do too. From time to time Anthropic deprecates a parameter that no longer applies to current models. After that, a newly released model can refuse the parameter, and a new API version can drop it across all models. The parameters `temperature`, `top_p` and `top_k` have met both outcomes, with removal coming in API version `2026-10-21`.

**Belief 2: Holding back the API version keeps a deprecated parameter working.** That depends on the model. Suppose an application stays on a version earlier than `2026-10-21` and sets `top_p` to a non-default value. If the request goes to a Claude 4.7 or later model, or to Claude Mythos Preview, the API returns a 400 error. A non-default `temperature` or `top_k` produces the same result on those models. The older version postpones the removal that covers every model, but it does not undo the rejection on these particular models.

**Belief 3: A deprecation notice is only advice.** A deprecated model still functions, but Anthropic assigns it a retirement date, and once it is retired, requests to it fail. Developers using Claude 1 and Claude Instant models were notified on September 4, 2024, and the models were retired on November 6, 2024, 63 days later. For publicly released models, Anthropic gives at least 60 days' notice before retirement.

The status code helps tell the cases apart. On the Claude API, the Messages API returns a 404 `not_found_error` for a retired model such as one from the Claude 1 or Claude Instant families. A rejected `temperature`, `top_p` or `top_k` returns a 400 error.